A community organizer who helps newcomers join Model Context Protocol (MCP) discussions finds that the project's behaviour rules are hard to follow on one point: the instructions for reporting a problem and escalating it read unclearly. She has been explaining them in her own words, and she would like the official wording improved.

The MCP Governance Working Group is responsible for that text. It drafts, revises, and maintains the MCP Code of Conduct together with the adjacent reporting and escalation documentation. A content revision takes two steps in order: the Working Group reaches consensus, and Core Maintainers then approve it. The group cannot change Code of Conduct content on its own authority. She can bring her suggestion to `#governance-wg` or the monthly working session. The group's stewardship covers the wording only, since individual incident reports are outside its purview.